n8n's first design for its AI Workflow Builder asked the model to generate a workflow's underlying JSON directly. JP van Oosten, Engineering Manager of n8n's AI team, said this "turned out to be quite a big challenge for models." Producing a complete workflow in one shot meant understanding the full schema, all node definitions and all connection logic at the same time. Van Oosten pointed to scarce examples: "These models haven't seen more than maybe 10,000 n8n workflows, compared to millions of TypeScript code files."